There is no breakpoint to position when you cache what an advisor model reads. On the Claude Messages API, `cache_control` on a content block marks a breakpoint, but the beta advisor tool, which an executor model calls for guidance, leaves boundary placement to the server. Your part is to opt in, since nothing is cached for the advisor's transcript by default, and to pick five minutes or one hour. Do so with `"caching": {"type": "ephemeral", "ttl": "5m"}` (or `"1h"`) on the advisor tool definition.